A drive-through ordering kiosk must answer before the next car pulls up, and the client wants a response time in seconds written into the proposal. The developer sees that Claude Sonnet 5.6 is rated Fast and is tempted to turn that word into a number.

The label can't be converted that way. Comparative latency ranks Claude models against the current lineup: Claude Haiku 5.5 is Fastest, Claude Sonnet 5.6 is Fast, and Claude Opus 5.6 and Claude Fable 5.2 are Moderate. It says which model tends to be quicker, not how long a request takes.

Actual latency depends on three things: the length of the prompt, the length of the output, and the thinking effort (the effort parameter, `medium` by default for Claude Sonnet 5.6 on the Claude API). The developer should time real orders with the full menu prompt and the intended effort level, then quote that measurement.